**How to set up a Thread to PR channel with Claude Tag**

These steps follow the example setup in "The Claude Tag guide for startups" (Michael Segner and Jacqueline Wibowo, November 13, 2026). Claude Tag is Claude added to a Slack channel with connectors to a team's tools. In the Thread to PR use case, any teammate, technical or not, posts an idea, collects live feedback from product, engineering and GTM in the thread, and has Claude produce a draft pull request reflecting that input. The guide says such requests otherwise get overlooked in Slack or wait in Linear or Jira among hundreds of tickets.

1. **Pick channels.** The examples are #quick-wins, #bug-bash, #product-feedback, #feature-requests, #ux-papercuts, #tech-debt and #design-polish.
2. **Add connectors.** The listed ones are GitHub, GitLab, Linear, Jira, Confluence, Notion, Figma and Sentry.
3. **Set threads and routines.** Keep one request per thread, and add a weekly backlog sweep, a daily PR roundup and a weekly shipped recap.
4. **Post the starter instruction** in the channel:

```
@Claude remember for this channel: when someone describes a bug or small feature, work on it in its own thread. Check for an existing ticket and read the related code first. If details are missing, ask for them or for a real example instead of guessing. If the change is small and contained, open a draft PR with a short summary of what changed and how you tested it. Never merge; a person reviews and approves. If it's too big or risky, say why and suggest a ticket.
```

The instruction sets two paths. A small, contained change becomes a draft PR with a note on what changed and how it was tested. A large or risky one gets an explanation and a suggested ticket. Merging is reserved for a person who reviews and approves.